**How to move from the τ-bench smoke test to the model sweep**

Anthropic's "Picking the Right Model" workshop at the Code with Claude conference includes a setup guide, `TAU_BENCH_SETUP.md`, for attendees who have no eval of their own. It installs τ-bench, Sierra's open-source benchmark for agentic tool use, from the `sierra-research/tau2-bench` repository. These steps pick up after installation. The workshop materials are not maintained.

1. **Confirm that the smoke test passed.** The smoke test is a one-task run on the `airline` domain. It passes when the process exits cleanly and prints the `Agent Performance Metrics` panel, whether `Average Reward` is 0.0 or 1.0.

2. **Open Claude Code in the `tau2-bench` directory.** Do this once the smoke test has passed, and ask Claude Code to run the `eval-audit-and-sweep` skill. The skill has two phases: an audit of an eval's reliability, and a sweep of that eval across models and inference parameters.

3. **Let Phase 2 load its companion file.** The sweep phase reads a file written specifically for tau2-bench. From it the skill already knows three things: where to patch the harness for thinking and effort settings, which 20 stratified airline tasks to use, and how to read the results.

4. **Let the skill build and run the grid.** It constructs the full model x thinking x effort grid, in which each cell is one combination of those settings, and runs it across multiple trials.

5. **Read the three comparison plots.** The skill plots pass rate against output tokens, pass rate against cost, and pass rate against latency. On τ-bench a task is scored pass or fail by whether the final database state matches the goal.